C++ projects built against the Zoom Windows SDK can fail to compile because of how the SDK's own headers depend on one another. That diagnosis, several header dependency bugs leading to compilation errors, comes from a document in the Zoom plugin for Claude, a partner-built plugin for planning, building and debugging Zoom integrations. Developers can find the plugin in anthropics/knowledge-work-plugins on GitHub, and the Windows Meeting SDK troubleshooting document in question is titled "Common Build Errors and Solutions".